`allow_package_managers` maps to concrete hostnames in a `limited` Claude Managed Agents (beta) cloud environment. At `true`, it opens, among others:

- Python: `pypi.org`, `files.pythonhosted.org`
- Node.js: `registry.npmjs.org`, `registry.yarnpkg.com`, `nodejs.org`
- Rust: `crates.io`
- Ruby: `rubygems.org`
- PHP: `packagist.org`
- Java: `repo1.maven.org`
- apt: `archive.ubuntu.com`
- Code hosting: `github.com`, `gitlab.com`, `bitbucket.org`
- Containers: `registry-1.docker.io`, `ghcr.io`

The list belongs to Anthropic and can change. Because access is granted by host, the sandbox can upload to these hosts as well as download from them.